**Code review: a thin prompt on a Python MCP server**

A teammate added this prompt, a set of instructions that clients can request, to a Python Model Context Protocol (MCP) server that has an `edit_document` tool. The file already provides `mcp` and `Field`.

```python
@mcp.prompt(name="format", description="Format")
def format_document(
    doc_id: str = Field(description="Id of the document to format")
) -> list[base.Message]:
    return [base.UserMessage(f"Convert {doc_id} to markdown")]
```

**Missing import.** The function uses `base.Message` and `base.UserMessage`, but the file never imports `base`. The line needed is `from mcp.server.fastmcp.prompts import base`.

**Unclear description.** "Format" only repeats the name. Every prompt needs a description clear enough that users understand what it does.

**Vague instructions.** A server prompt should hold detailed, specific instructions, and this one is a bare request. It should name the formatting wanted, such as headers, bullet points and tables.

**No link to the server's tools.** Prompt authors should consider how a prompt works with their server's tools and resources. A prompt can name a tool directly, so this one should tell Claude to use `edit_document`.

The revised version:

```python
from mcp.server.fastmcp.prompts import base

@mcp.prompt(
    name="format",
    description="Rewrites the contents of the document in Markdown format."
)
def format_document(
    doc_id: str = Field(description="Id of the document to format")
) -> list[base.Message]:
    prompt = f"""
Your goal is to reformat a document to be written with markdown syntax.

The id of the document you need to reformat is:

{doc_id}

Add in headers, bullet points, tables, etc as necessary. Feel free to add in extra formatting.
Use the 'edit_document' tool to edit the document.
"""
    return [base.UserMessage(prompt)]
```

Before merging, the author should test the prompt thoroughly with different inputs, since a single document id isn't a thorough test.